A developer maintains an internal dashboard that lists what a sales-research agent has saved about each account. She is changing the beta header on these calls from `managed-agents-2026-04-01` to `agent-memory-2026-07-22` and fears that rows will reshuffle or that her folder filters will start matching differently.

The dashboard reads from a Claude Managed Agents memory store (beta), where each text document, or memory, has a path. Its listing call is:

```
GET /v1/memory_stores/{memory_store_id}/memories
```

This endpoint behaves the same under either header. Results arrive in a stable order that the server defines, and the `path_prefix` and `depth` parameters apply identically. Her listing logic needs no header-specific branch.

She does have to replace the old value and not add to it, because a memory store request carrying both headers returns a 400 error. On Amazon Bedrock these requests stay on `managed-agents-2026-04-01`.